Devon, a musician, has just opened an account on another exchange and set up a new wallet. He wants both included in his crypto tax records and is curious whether his AI assistant has any tools for hooking up sources and looking at accounts.

He uses Summ, which turns history from exchanges, wallets and blockchains into crypto tax reports. The Summ connector on the Claude marketplace gives an assistant direct access to a Summ account, and its tool list has six entries that concern sources and accounts:

```
connect_exchange
connect_wallet
find_integration
get_account_import_url
get_import_instructions
get_accounts
```

The names `connect_exchange` and `connect_wallet` line up with Devon's two new sources. Alongside them sit `find_integration`, `get_account_import_url`, `get_import_instructions` and `get_accounts`. Getting sources connected matters because the connector's search spans every connected source, exchange and chain.